`AnthropicOkHttpClient.builder().fromEnv()` begins a combined configuration in the Anthropic Java SDK. The `.fromEnv()` step configures the builder from system properties such as `anthropic.baseUrl` or environment variables such as `ANTHROPIC_BASE_URL`. Explicit option calls follow it in the same chain, here `.apiKey(...)`, before `.build()` produces the client for the Claude API.

```java
AnthropicClient client = AnthropicOkHttpClient.builder()
    .fromEnv()
    .apiKey("my-anthropic-api-key")
    .build();
```